Estimates from a construction-bidding tool cost too much to produce, because one strong agent reads every drawing, prices materials and drafts the bid letter. The developer wants the routine parts done by cheaper helpers and wants to watch each helper separately.

A roster in Claude Managed Agents (beta) fits. The roster is the list in `subagents.predefined_agents`, inside the agent's `multiagent` block of type `multiagent_20261001`. The lead agent hands well-scoped tasks, such as pricing the lumber, to cheaper workers or specialists on that list, each with its own system prompt and tools.

Every roster agent works in its own session thread, a context-isolated event stream, and the developer can list those threads and stream them. The lead agent can also have an advisor, a model it consults mid-turn. On Amazon Bedrock, only the older `coordinator` type is accepted and advisor models are not available.